Jun, a designer who also writes frontend code on a Mac, needs Claude Code to look at one component and a picture of a broken layout. He has been pasting the whole component into the prompt and describing the picture in words, because Cmd+V did not bring the image in.

For the file, he types `@` followed by the path, which tab-completes. Claude Code reads the mentioned file before Claude responds, so nothing needs pasting.

For the screenshot, he can drag the image into the terminal or press Ctrl+V. On a Mac the key really is Ctrl, because Cmd+V pastes text. The same method works for error dialogs, UI mockups and whiteboard photos.